**Admin checklist: rolling out Claude's Google Workspace connectors**

This checklist is for organizations on Claude Team or Enterprise plans that also use Google Workspace. Two roles are involved: the Claude Owner or Primary Owner, and the Google Workspace admin.

**On the Google side**

- If members can't connect, sometimes with the message "Access blocked: your institution's admin needs to review Claude for Google Drive," Claude may need trusted status. Go to Security > Access and data control > API controls > Manage third-party app access. Click "Add app," pick "OAuth App Name," search for "Claude," and set it as "Trusted."
- Allow roughly 15 minutes for Google's policy to propagate before members retry.
- Expect a single approval. Live editing of Google Docs, Sheets, and Slides runs through the same Claude for Google Drive app, so there is no extra approval per file type.

**On the Claude side**

- An Owner or Primary Owner enables the connectors for the organization before members can authenticate.
- The same roles can later disable the Google Workspace connectors in Organization settings > Connectors. Members can turn off particular tools for themselves from the chat interface.
- Decide whether members may let Gmail sending run unprompted. In Auto mode, Claude can send, reply to, and forward email without asking, except when an automated check marks the action as risky or the organization requires approval. Because the check can miss risky actions, tell members that Manual is the mode for approving these actions personally.

**For questions about data:** information handled through these connectors is encrypted in transit and at rest.